An eval for a system that issues refunds, sends emails or looks up records needs a safe place to run and realistic requests to test. Claude gets both from the person, in a single message, before it writes a task or runner, as the Baseline step of Anthropic's single-agent-loop-kit directs. It asks for a non-production entry point with test accounts, a sandbox or stand-ins, and for ten to twenty real requests, or the commonest requests per subagent if none can be shared. It then waits. `PLAN.md` records the entry point, what makes it safe, who said so and where the tasks come from, for later sessions.